With one copy of the server running, a travel tool's follow-up questions work every time. After an on-call engineer scales it to several copies, some calls hang even though the user has answered.

Model Context Protocol (MCP) proposal SEP-2322 (created 2026-02-03, status Final) explains this symptom. In SSE-based elicitation, where the server asks the client for more information over an SSE stream, the client's response is a separate request. The load balancer routes it independently of the original tool call. The response can land on server instance B while instance A holds memory and waits. Instance A must somehow discover what B received, and that step requires statefulness on the server side. Multi Round-Trip Requests, the mechanism SEP-2322 specifies, handles such requests without shared storage or stateful load balancing. It is a breaking change, with requirements in the current MCP specification.